Type errors are blocking a developer at a food-delivery startup. Their Go support bot should look up order status by itself while its reply appears live, but passing in the request struct from the bot's plain chat code doesn't compile.

The helper involved is the streaming tool runner in the Claude API Go SDK, a beta feature that builds each message and runs its tool calls. It lives under `client.Beta.Messages` and takes beta types:

```go
runner := client.Beta.Messages.NewToolRunnerStreaming(tools, anthropic.BetaToolRunnerParams{BetaMessageNewParams: params, MaxIterations: 5})
```

The first argument, `tools`, is a `[]anthropic.BetaTool`, which here would include the order lookup. The second is an `anthropic.BetaToolRunnerParams`. Its `BetaMessageNewParams` field receives `params`, which must be a `BetaMessageNewParams`, whereas `client.Messages.NewStreaming` takes an `anthropic.MessageNewParams`. The same struct holds `MaxIterations`, set to 5 in this example. Events are then read through `runner.AllStreaming(ctx)`.